`disabledBuiltinTools` is the configuration list in Claude Desktop on third-party (3P) that removes built-in tools from the app. Adding the names of the two web tools takes away Web Search, which runs search-engine queries, and Web Fetch, which retrieves the contents of a URL:

```json
["WebSearch", "WebFetch"]
```

One exception applies. While the organization routes Web Fetch through its own MCP server, the `"WebFetch"` entry doesn't remove Web Fetch.